A landscaping company owner wants Claude to find new commercial clients, but she worries about waking up to find emails already sent in her name and deals she never agreed to sitting in HubSpot.

The grow-pipeline skill in Anthropic's small-business plugin (GitHub repository anthropics/knowledge-work-plugins) builds a prospect list, writes outreach and logs each touch to the CRM, the system that holds customer records. It lists approval gates that must hold. No outreach sends without an explicit batch approval, and messages stay drafts until then. That approval covers one specific batch and states how many messages, to whom, on what schedule and from which account. No CRM write happens without a yes from the owner, and no deal is created unprompted. Until she approves, her messages remain drafts and her HubSpot records are left as they are.